The publish-and-host skill is part of Build Once AI Pages, a plugin in the Claude marketplace. It publishes and hosts a web page made in the conversation. According to the skill's description, the page goes online at its own Build Once address in one step, ready to share with a link. The description also says to use the skill when someone asks to publish.